A lab technician has a written procedure for cleaning instrument readings, a script that does the math and a report template. He wants to hand all three to Claude as one package and needs to know what can hold them.

A Skill fits, based on the comparison table in Anthropic's "Skills explained" guide of March 5, 2026. The table lists the contents of each building block:

- Skills: instructions, code and assets
- Prompts: natural language
- Projects (workspaces with a knowledge base): documents and context
- Subagents (specialized assistants for delegated tasks): full agent logic
- MCP (the Model Context Protocol for external systems): tool definitions

On whether code can be included, the table says yes for Skills, subagents and MCP, and no for prompts and Projects. His procedure, script and template correspond to a Skill's instructions, code and assets.